**Reference table: the research framework in reg-gap-analysis**

Before comparing a regulation with a company's practices, the reg-gap-analysis skill of Anthropic's ai-governance-legal plugin has Claude research the AI regulatory regimes currently in force for each jurisdiction in the user's regulatory footprint, meaning the record of what already applies to the company. Six items are identified for every regime.

| Item | What Claude is to establish |
|---|---|
| Scope | Who is covered: provider/builder, deployer, distributor or user, along with any sectoral carve-outs |
| Applicability thresholds | Limits based on revenue, user count, headcount, compute, model category or affected-population size |
| Risk-tier definitions | How the regime separates prohibited, high-risk, limited-risk and minimal tiers, and what falls in each |
| Substantive obligations | Transparency, documentation, human oversight, bias testing, registration, incident reporting and vendor flow-down |
| Enforcement mechanism | The regulator, the penalties, and any private right of action |
| Effective dates | Which obligations are live and which are upcoming |

The last row needs care for two reasons that the skill gives. Many AI laws phase in their obligations over 2-4 years, and the date on which enforcement begins often differs from the date on which the law takes effect.

Three further rules govern how findings are reported. Regulatory text is cited with pinpoint references. Provisions that remain subject to ongoing interpretation, delegated acts or pending rulemaking are flagged. Currency is verified before any advice is given, since the AI regulatory landscape changes quickly. The gap analysis that follows is built from these researched requirements instead of from hardcoded reference tables.